Priya works in a monorepo and wants to know where Claude came from and where it landed each time it runs `cd` into another package. She had been comparing paths by hand in the transcript.

Claude Code has a hook event for this, CwdChanged. A hook is a handler, such as a shell command, that Claude Code runs automatically at a set point in a session. CwdChanged fires when a shell command in the main conversation changes the working directory. Besides the common input fields, its JSON carries `old_cwd`, the directory before the move, and `new_cwd`, the directory after it. A command hook reads this on stdin:

```json
{
  "session_id": "abc123",
  "transcript_path": "/Users/.../.claude/projects/.../transcript.jsonl",
  "cwd": "/Users/my-project/src",
  "hook_event_name": "CwdChanged",
  "old_cwd": "/Users/my-project",
  "new_cwd": "/Users/my-project/src"
}
```

Her script can pull both values with `jq` and act on the pair.